When deleting a Managed Agents session through the Claude API on Amazon Bedrock, a caller can attach a version string and a list of beta values to the request. Both travel as HTTP headers, and both are marked optional. The string goes in `anthropic-version`, and the array of `AnthropicBeta` values goes in `anthropic-beta`. These are the two headers defined for the beta Delete Session (Amazon Bedrock) endpoint, `DELETE /anthropic/v1/sessions/{session_id}`.